**Q: I'm getting "Client is not connected to any server" from my Rust MCP chatbot as soon as I send a question. What triggers that, and what should happen instead?**

That error comes from `process_query` in the Rust client of the Model Context Protocol (MCP) tutorial, version 2026-07-28. The method requires an active session, so it fails with this message when `self.session` is `None`. Call `connect_to_server` successfully first, since that method stores the session.

Once a session exists, `process_query` starts the conversation history with one user message containing a text block for the query. It then makes an initial Claude API call with the tools:

```rust
let session = self
    .session
    .as_ref()
    .context("Client is not connected to any server")?;

let mut messages = vec![Message::user(vec![json!({"type": "text", "text": query})])];
let mut content = self.request_model(&messages).await?;
```

`request_model` is the client's own method for sending a request to Claude.